**What to do with thinking in stored transcripts**

Applications that save Claude API conversations and resend them later should return thinking blocks unmodified, to a model able to read them, so that prompt caching is unaffected. Which model produced the thinking matters. If it was Claude Mythos 5.2 or Claude Fable 5.2, every earlier-released model is unable to read it, and sending the transcript to one of them triggers a drop. The cached message history then differs starting at the removed block. This is the dropped thinking block case, which has no cache-preserving form.